**How to spend your own time in an AI code migration**

An AI code migration uses agents to translate, compile and test a codebase in a new language while engineers write the rules and verification loops. Anthropic's July 2026 guide to running such migrations with Claude Code lists practices that it says held up across every project. Several of them concern what the engineer should do.

1. **Plan before you commit.** Anthropic warns against following its guide blindly, since each migration is different. Treat it as a starting point and plan your specific migration with Claude first.

2. **Put your hours at the front.** The rulebook (the rules for translating the code) and the stress test (a trial run used to refine those rules) take the most time. What follows is mostly queues burning down.

3. **Define "done" mechanically.** The work queue should be mechanical and resumable, and done should mean "the output file exists on disk." In the translation step, a batch script rebuilds the queue from disk each time, so the migration can be resumed.

4. **Set up adversarial review and mechanical verification.** Adversarial review allows longer-running tasks and is often worth the tokens it consumes. For verification, let scripts be the referee: a compiler, a diff or a test suite.

5. **Watch patterns rather than single failures.** Individual failures are the loop's job, and fixer agents burn them down. Your attention belongs on the patterns.